**Path references in `ant apply` files**

Files synced by the Anthropic CLI's `ant apply` point to other Managed Agents resources by path instead of ID, relative to the file that names them. An agent file lists a skill like this:

```yaml
skills: [../skills/pr-summary]
```

A deployment file names its agent and environment:

```yaml
agent: ../agents/summarizer.md
environment_id: ../environments/cloud.yaml
```

The command also applies whatever the passed files reference, working in dependency order and filling in the IDs.